**tinyshop (Claude Managed Agents example data)**

tinyshop is a sample codebase kept in the `anthropics/claude-cookbooks` GitHub repository, at the path `managed_agents/example_data/pr_review/tinyshop`. It belongs to the example data for Claude Managed Agents, Anthropic's hosted runtime for stateful, tool-using agents. The code implements a small shop service with eight areas: a catalog, stock, orders, coupons, payments, shipping, emails and reports. A file named `RULES.md` sets out the rules that the tinyshop code must keep.